A whole-mailbox search in Claude for Outlook returns nothing from Deleted Items or Junk Email whenever the organization blocks one or more Microsoft Purview labels, and listing subfolders may not work under that condition either. Individual messages can be missing too, because any email with a blocked or unreadable label is omitted from lists and search results. The cause of these gaps is sensitivity label blocking, which organizations on Enterprise plans can set up.